Riders of a ferry-schedule assistant stare at a blank screen while Claude browses, so its developer wants a progress indicator to update around each browser action. Editing every method by hand would be tedious.

The browser toolset in Anthropic's Python and TypeScript SDKs (beta) offers one place for this. Subclass your driver, the class that operates the browser, and override `execute`. Code ahead of the parent's `execute` call is a before hook, and code following it is an after hook. Both wrap every member call, a member being one action such as `navigate`.

```python
class ProgressBrowser(MyBrowser):  # MyBrowser is your driver
    def execute(self, context, name, input):
        show_step(name)  # your function
        result = super().execute(context, name, input)
        mark_done(name)  # your function
        return result
```

The override has a side effect: the SDK now counts all members as implemented. Disable the ones your driver can't serve through `configs` before using the subclass.